**"Show, don't just tell" in the StockPilot workshop**

"Show, don't just tell" is a rule in the CLAUDE.md of the StockPilot workshop (Code with Claude 2026), directing Claude Code to ground each lesson in something the learner can see. The file gives three cases. Before deleting the `list_low_stock` tool, Claude Code should run it and show the 400-row output. Before enabling the `forecasting` skill, it should open `SKILL.md` and quote the JSON contract that fixes the handoff. Before claiming "this is slow," it should count tool calls in the actual transcript.